A support engineer for an auction house's live-bidding app keeps getting reports of a failure that she cannot explain, and she wants a record of what the video layer was doing at the time. The app uses the Zoom Video SDK for Windows.

The troubleshooting guide in the partner-built Zoom plugin (anthropics/knowledge-work-plugins) shows how to enable SDK logging for debugging. Two fields are set on `ZoomVideoSDKInitParams`, the SDK's initialization parameters: `enableLog` switches logging on, and `logFilePrefix` supplies a prefix for the log files.

```cpp
ZoomVideoSDKInitParams params;
params.enableLog = true;
params.logFilePrefix = L"zoom_video_sdk";
```

She asks the developers to include these lines in a build. The SDK then writes its logs to `%APPDATA%\ZoomVideoSDK\logs\`, which is the folder she checks after reproducing the failure.